**Why a notebook cell loses its output after Claude Code edits it**

A code cell in a Jupyter notebook may show no saved output and no execution count after Claude Code rewrites it. Running that cell again brings the output back, and cells that use its functions or variables should be run again too. The cause is the NotebookEdit tool: replacing a code cell's source wipes that cell's stored outputs and execution count from the notebook file.